**Q: I understood everything under `.claude` was protected in Claude Code. So how come plan files and memory notes don't get the protected-path treatment?**

`.claude` is a protected directory, meaning each permission mode has a special rule for writes to it, but a few locations are exempt. The exceptions include:

- Claude's own git worktrees under `.claude/worktrees/`
- The current session's own plan files in `~/.claude/plans/`, or in the `plansDirectory` you set
- A background session's own scratch directory at `~/.claude/jobs/<id>/tmp/`
- Markdown files in the project's auto memory directory, such as `~/.claude/projects/<project>/memory/`
- Markdown files in a subagent memory directory, such as `.claude/agent-memory/`

The two memory exceptions cover Markdown files only, and they hold only in a session started without `--restricted`.